Users of Renata's booking app get logged out at random. The cause is spread across a session handler, a configuration file and some middleware. Her inline code assistant only sees the file she has open, so its suggestions patch one piece and miss the rest.

Claude Code differs from such assistants because it sees the whole project and can work across it. Renata runs `claude` in the project directory, which gives it access to the files there and in subdirectories, and asks it to "fix the authentication bug." Claude searches for the relevant files, reads several of them to understand the context, makes coordinated edits across them and runs tests to verify the fix.

Claude Code also commits the changes if asked, so Renata adds that request when she wants the fix recorded in git.